**Q: I want to create a Zoom user and then immediately book an onboarding meeting for them. How does the second step learn the new person's ID?**

In the chain pattern from the Zoom plugin's authorization-patterns reference (anthropics/knowledge-work-plugins repository), each operation is an object with `name`, `requiredScopes` and an async `execute(token, previousResults)`. The example `userMeetingChain`, written for your own backend, runs `createUser` and then `createMeeting`. The second step finds the `createUser` entry in `previousResults`, the list of earlier step results, and reads the ID from its `data`.

```javascript
const userMeetingChain = [
  {
    name: 'createUser',
    requiredScopes: ['user:write:admin'],
    execute: async (token, previousResults) => {
      return await createUser({
        email: 'new@example.com',
        firstName: 'New',
        lastName: 'User'
      }, token);
    }
  },
  {
    name: 'createMeeting',
    requiredScopes: ['meeting:write:admin'],
    execute: async (token, previousResults) => {
      const user = previousResults.find(r => r.name === 'createUser').data;
      return await createMeeting(user.id, {
        topic: 'Onboarding Meeting'
      }, token);
    }
  }
];
```